Three linked Claude Enterprise organizations share an employee, and the first has already signed that person out. Apps holding OAuth tokens for the second and third organizations still work, since one request doesn't touch them. Each remaining organization has to repeat the sign-out with its own `write:members` key. No new lookup is needed, because the person's `id` doesn't differ between organizations. In Python, each one calls the beta Admin API endpoint `POST /v1/organizations/users/{user_id}/sign_out` like this:

```python
client = anthropic.Anthropic()

user = client.beta.organization.users.sign_out("user_01AbCdEfGhIjKlMnOpQrSt")
```